**Creating the /ask-the-company skill in Claude Cowork**

`/ask-the-company` is a skill made from the work of a Claude Cowork task in which Claude answered engineers' test questions across company systems. Create it only once Claude answers those questions well, by telling Claude what to call it:

```
Make what we've done in this task so far into a skill called /ask-the-company.
```

Afterwards, review the skill. If Claude hasn't saved it already, save it yourself.